Two colleagues at a logistics company bring the same complaint to lunch: neither can get to their coding sessions from a phone. Hana finds no tab for them anywhere in the Claude app. Deshawn gets a message reading **Not available in this app**.

These symptoms point to different causes. When the **Code** tab, the entry point to Claude Code sessions in the Claude mobile app, is missing, the person's plan or organization may not include these features. Hana should check availability for her subscription plan.

Deshawn's message, and its sibling **Not available in a mobile browser**, call for a question to someone else. He should ask an Owner of the organization whether the company restricts access to the Claude mobile apps.